Do you run a server for your app? The answer settles most of the setup choice for signing in with Claude (beta). With no server, a mobile, desktop, or CLI app registers as a public client. An app that lives only in a browser can't take that route, whatever the Console's **Public client** list says, because CORS is unsupported on the token endpoint. It needs a back end added first. Every app with a server, including that one, registers as a confidential client.